Next to its predecessor Claude Fable 5, Claude Fable 5.2 keeps four specifications unchanged: a 1M-token context window, 128K max output on the synchronous Messages API, adaptive thinking that is always on, and `high` as the default effort on the Claude API. Price and knowledge have moved. Claude Fable 5.2 costs $8 per million input tokens and $40 per million output tokens, against $10 and $50 for Claude Fable 5. Its reliable knowledge cutoff is June 2026, where the legacy model's is January 2026.